**We have a set of brutally hard reasoning problems and tokens to spare. How should we decide whether `max` effort on Claude Opus 4.8 earns its place?**

Decide by testing it. Intelligence-demanding tasks like yours are exactly where `max`, the highest level of the effort parameter, deserves a trial, and it can deliver performance gains in some use cases. Those gains are not guaranteed. The additional token usage might bring diminishing returns, and Claude Opus 4.8 at `max` can sometimes be prone to overthinking. Run your problems at `max` and at a lower level, then compare quality with tokens spent. During the trial, set a large max output token budget, starting at 64k tokens, so the model has room to think and act.